**Our nightly report is a scheduled deployment, and downstream jobs expect it exactly on time. Can I promise that after we switch to self-hosted Claude Managed Agents?**

Don't promise it yet. On a self-hosted Claude Managed Agents server, runs of a scheduled deployment can be late or skipped. Learn when that happens before other jobs depend on the timing, and make those jobs tolerate a delayed or missing report.

Timing is only half of the check. Scheduled deployments on a self-hosted server also have extra limits, compared with the hosted service, on what they can use. Compare what your nightly report relies on against those limits before you recreate it on your server.